A beekeeping club's hive log summarizer was written against Claude Haiku 3 and left alone for a long time. A new volunteer inherits it and wonders whether swapping one name will revive it.

The old model is no longer an option: Claude Haiku 3 and Claude Haiku 3.5 are retired on the Claude API, Amazon Bedrock, and Claude Models on Google Cloud (Google managed). Moving Messages API code from either one to Claude Haiku 5.5 takes two passes.

First come all the changes that apply when leaving Claude Haiku 4.5, such as recounting tokens, removing `temperature`, `top_p`, and `top_k`, selecting content blocks by `type`, and ending `messages` with a user turn. Then come the changes specific to the older models: the model ID, the code execution and text editor tool versions, two stop reasons, trailing newlines in tool call strings, and a review of the prompts.